Deleting records or voiding an invoice through Claude takes two permissions when the books are kept in SuperBooks. The connector's credential must hold the relevant scope, and a switch set at team level must be turned on from its default OFF position. That switch, which guards the destructive operations of the SuperBooks connector, is named "Destructive AI tools".